**`marketplace_sync_bin_directory_not_allowed` versus `marketplace_sync_plugin_unrecognized_keys`**

`marketplace_sync_bin_directory_not_allowed` is a code in Claude Enterprise Plugins API marketplace validation reports for a plugin with a top-level `bin/` directory. It appears in `plugin_errors`, the list of plugins a synchronization would skip, and any entry there turns `valid` to `false`:

```json
{
  "name": "deploy-helper",
  "error": "The plugin has a top-level bin/ directory.",
  "error_code": "marketplace_sync_bin_directory_not_allowed"
}
```

`marketplace_sync_plugin_unrecognized_keys`, raised for unknown top-level keys in `plugin.json`, lands in `plugin_warnings` instead, and warnings never make `valid` false.